`anthropic[vertex]` is the pip extra that installs the dependencies of `AnthropicVertex`, the Anthropic Python SDK's client for Claude Models on Google Cloud (Google managed). The class itself is part of the base `anthropic` package. The Anthropic managed offering on Google Cloud is served by a different client, the beta `AnthropicGoogleCloud`, which has its own `google_cloud` extra.

```bash
pip install "anthropic[vertex]"
```

```python
from anthropic import AnthropicVertex
```